Employees who want Claude as an extension in their browser are looking for a specific product, and their administrator will want to know whether it can be governed. The product is Claude in Chrome, and it has both permissions and admin controls. An organization deploying Claude Enterprise can consult Anthropic's safety best practices for the extension when setting it up.